**Comparison: a written assumption and a silent guess**

In Anthropic's Small Business plugin, the proposal-builder skill separates two ways of pricing a job around a fact that is not yet known. Both involve assuming something. The skill permits one and forbids the other.

*The written assumption.* Claude is told to use this when the job needs to move. The assumption is placed in the customer-visible text of the proposal. In the sample that the skill provides, it comes with a priced contingency, an amount added if the assumed condition does not hold:

```
This quote assumes roof access by existing ladder. If a crane or lift is
required, add USD 1,800.
```

The skill's discovery extraction reference claims that this sentence "has saved more margin than any pricing refinement." Its explanation is that the sentence converts a dispute into a pre-agreed line item.

*The silent guess.* Here the assumption shapes the number but appears nowhere in the proposal. Claude is told never to do this. The skill's reasoning, in its own words, is that "A number with an invisible assumption behind it is the mechanism by which a profitable job becomes a loss."

Applied to the roof example, both quotes could be built on ladder access. Only the written version tells the customer so and states in advance what a crane or lift would add.